"Ask about your VS Code terminal" is the title of an entry that Anthropic published in the Claude changelog on December 13, 2026. The entry, filed under the IDE surface and the Engineering department, announced a change to the Claude extension for VS Code. According to the announcement, users can now ask Claude why a build failed in VS Code without copying the terminal output into their prompt. Some setups do not have the feature, including third-party providers and setups with telemetry turned off.